To make a code editor plugin's local index lighter, its author kept every fourth number of each vector, reasoning that an even sample would preserve the most meaning. The vectors are embeddings from `voyage-code-4`, a Voyage AI by MongoDB model for code retrieval and agentic coding; Anthropic offers no embedding model itself.

An even sample is the wrong subset. Voyage AI models that support several output dimensions generate Matryoshka embeddings, in which one vector holds representations running from coarse to fine. `voyage-code-4` returns 1024 floating-point dimensions by default and also offers 256, 512 and 2048.

Such a vector is shortened by keeping its leading dimensions, for example the first 256, and then normalizing the result to length 1 again. For code that hasn't been embedded yet, passing `output_dimension=256` gets the short vector straight from the API.